**Q: Has anyone working in cybersecurity commented on Claude Platform on AWS? Curious what changed for them.**

Jonathan Echavarria, a Principal Research Scientist, is quoted about it on Anthropic's "Claude on AWS" page. Claude Platform on AWS is the API option that gives access to the full Claude Platform with AWS-native authentication and billing. Echavarria named three results. It helped simplify how his organization accessed Claude. It improved the experience for key users such as its Claude Code engineers. It also gave the organization a practical path to integrate further frontier AI capabilities into its cybersecurity and engineering workflows, which he said happened "while staying within our existing cloud operating model."